A sports league's status board marks a Slack channel as "Claude off", yet staff say Claude answers there. The board's code treats any empty on/off value as off.

The board reads from the Claude Tag API, a beta for Claude Enterprise organizations that manages Claude Tag (Claude as a teammate in Slack). The channel returned this:

```json
"settings": {
  "enabled": null,
  "instructions": "Answer in the language of the question.",
  "model": null,
  "environment_id": null,
  "guest_policy": null,
  "reply_mode": null
}
```

A channel's `settings` object contains only what that channel stores. Values inherited from its workspace are left out. An `enabled` of `null` therefore means that the channel inherits whether Claude is on, and it reveals neither state. The board should label `null` as inherited, and read what applies in the channel to find out whether Claude is really on there.